Lucía, a structural biology student, remembers that looking things up in scientific databases just worked in the Claude Science desktop app. After switching to Claude, she goes looking for the same list of ready-made database links and wonders where they went.

The two versions organize this differently. In the old desktop app, which has closed, scientific databases were offered as featured connectors that were on by default. In Claude Science in Claude, scientific databases are reached through skills and connectors that come inside the Claude Science plugins. So the place for Lucía to look is the Claude Science plugins: the skills and connectors they contain are what give her access to scientific databases now, in place of the app's featured connectors.